The older-servers change in Claude Desktop, announced by the notice "Claude may stop connecting to some older servers", has one deadline: have affected HTTPS and SSH servers ready by January 4, 2027. This date replaces any other date shown in the notice or in the changelog. It concerns the servers that commands such as `curl`, `git` and `ssh` reach in chats and tasks, in Claude for Government and Claude Desktop on third-party (3P). Hosts for SSH remote sessions have a separate notice, with different requirements and dates.